**Will any MCP server work behind a Claude Enterprise tunnel? Mine is an internal tool with no login.**

Not as it stands. A server that you expose through a Claude Enterprise MCP tunnel has to meet three conditions: it uses the Streamable HTTP transport, it requires OAuth, and it fits the limits for MCP servers. A server with no login fails the second condition, so add OAuth before creating a route to it. If it speaks some other transport, it needs to move to Streamable HTTP as well.

Don't count on the tunnel stack to supply the missing authentication. The stack's proxy doesn't authenticate its caller, which means that any process able to reach the proxy can reach your MCP servers.